**Q: Before I build: are there any catches when combining tools with a fixed thinking budget on Claude Haiku 4.5?**

Two of them. A fixed budget means extended thinking (`thinking.type: "enabled"` with `budget_tokens`), a deprecated feature of the Claude Messages API. First, forced tool calls, where the request requires Claude to call a tool, return an error while extended thinking is on. A design that depends on forcing a tool can't also set a thinking budget on that request. Second, thinking between tool calls needs a beta. Setting the budget alone doesn't give you reasoning between one tool call and the next.